Two tickets reach Leo, who maintains a Mac app for online workshops built on the Zoom Video SDK. In one, a participant's media state is stuck. In the other, the app has behaved inconsistently since an update.

The fast decision tree in the Video SDK macOS runbook, part of the partner-built Zoom plugin for Claude, covers both symptoms. Stuck media state points to a listener binding or order issue, or to a permission or device problem. Inconsistent behavior after an update points to a version mismatch between the wrapper and the native SDK.

For the first ticket, Leo checks that listeners are bound and registered at initialization, as the runbook's lifecycle order specifies, and then looks at permissions and devices. For the second, he compares the wrapper version with the native SDK version.